A candle maker's online store brought its own certificate authority and server certificate when it connected Claude to a Kubernetes cluster. After uninstalling, the developer ran the sample delete command unchanged, and several secrets survived.

For a removed Helm install of a Claude Enterprise MCP tunnel, list first and then edit the delete command to name each Secret found, on the departing install only:

```bash
kubectl -n mcp-tunnel get secrets
kubectl -n mcp-tunnel delete secret mcp-tunnel tunnel-connect
```

Look for these Secrets:

- `mcp-tunnel`: CA and server certificate, stored by setup
- `tunnel-connect`: connect token
- `tunnel-setup`: setup token
- `tunnel-ca`: your own CA
- `tunnel-tls`: your own server certificate

The listing decides the final command, because a name changes when you replace a connect token or your own CA.